To keep `tool_use` and `end_turn` branches from ever seeing a half-finished server-side tool turn, Python code for the Claude API can clear pauses first. Immediately after each request, it loops at most five times, exits when the response is no longer paused, and otherwise appends the content and calls the API again:

```python
for _ in range(5):  # cap the resumes
    if response.stop_reason != "pause_turn":
        break
    messages.append({"role": "assistant", "content": response.content})
    response = client.messages.create(
        model="claude-opus-5-6", max_tokens=16000, messages=messages, tools=tools
    )
```

If the turn is still paused afterwards, raise an error. After any response has included a code execution container, add `container=<last container.id>` to the call. This is the `pause_turn` resume block.